**Q: Azure key has the right tag and a supported type. Claude Console still shows Connection failed. Ideas?**

Two causes remain for a customer-managed encryption key (CMEK) on Azure Key Vault, and neither is about the key itself.

One is timing. A new role assignment can take a few minutes to take effect, so if you made the assignment recently, wait and then try the verification again.

The other is the vault's network configuration. Its network rules may be blocking Anthropic, in which case you should check them against the vault settings Anthropic needs. If neither explains the failure and no other documented cause fits, contact your Anthropic account team.